Connected to a jump host with only a terminal, a developer on a laundry-pickup assistant wants to test whether Claude can reach the routing MCP server she just exposed. She does not know the hostname to try.

The cluster already holds it. When the Helm chart for MCP tunnels (research preview on Claude Platform) is installed with programmatic access and an empty `tunnel.id`, its setup component creates the tunnel and stores the domain in the `mcp-tunnel` Secret under the key `tunnel-domain`. This command reads and decodes it:

```bash
kubectl -n mcp-tunnel get secret mcp-tunnel \
  -o jsonpath='{.data.tunnel-domain}' | base64 -d
```

She needs that domain for verification. The end-to-end check uses `https://<route>.<your-tunnel-domain>/<path>` in a Managed Agent session or a Messages API request, where `<route>` is a key from `gateway.config.routes` and `<path>` is what the upstream MCP server serves at.